A community theater streams play readings on Zoom and prefers that a volunteer type the dialogue on screen by hand. The feature for this is manual closed captions, in which the host assigns someone to type. According to the Zoom plugin's Windows Meeting SDK example, setting them up is for the host only. It takes two calls on `IClosedCaptionController`, the caption interface. `EnableCaptions(true)` comes first and enables the captions feature. `EnableMeetingManualCaption(true)` follows and enables manual caption mode. The example compares each returned `SDKError` with `SDKERR_SUCCESS` and prints an error for a call that fails.

```cpp
// g_captionController is the IClosedCaptionController*
SDKError err;

err = g_captionController->EnableCaptions(true);
if (err != SDKERR_SUCCESS) {
    std::cerr << "Failed to enable captions: " << err << std::endl;
}

err = g_captionController->EnableMeetingManualCaption(true);
if (err != SDKERR_SUCCESS) {
    std::cerr << "Failed to enable manual captions: " << err << std::endl;
}
```